A tag listed as a plain string in `rules.json` is not passed as a string to Tres Finance's `upsertRule`. Each one is written in the format `[{"id": "TAG", "name": "TAG"}]` under `filters.tags`, so a condition of `"tags": ["SPAM"]` is sent as:

```json
"tags": [{"id": "SPAM", "name": "SPAM"}]
```

Wallet conditions take a lookup instead: `erp.wallets` supplies the `id`, `address` and `parentPlatform` that turn `conditions.wallets` into `filters.wallets`. Both rules come from the mapping in `tres-erp-rule-suggestions`, the TRES Finance plugin's skill for ERP accounting rules.